`SetTracerProvider` and `SetTextMapPropagator` are the two functions in the OpenTelemetry `otel` package that a Go program calls to set up tracing for the Anthropic Go SDK. The first registers the tracer provider, which creates spans. The second registers the propagator, which writes trace context into request headers.

```go
otel.SetTracerProvider(provider)
otel.SetTextMapPropagator(propagation.TraceContext{})

client := anthropic.NewClient()
```

Order matters for the provider: its registration has to happen ahead of the first SDK call that is meant to be traced.